**Q: When Claude Code reports "All tests pass", should I accept that or rerun everything myself?**

Do neither by default, and ask Claude for evidence. That means the command it ran together with its output, or the screenshot if the check was visual. "All tests pass" tells you very little by itself, and reading the real output is faster than rerunning the check yourself.

The advice holds whichever kind of check you use: an instruction in the prompt, a `/goal` condition, a `Stop` hook or `/code-review`. It counts most for a session you weren't watching, because the output or screenshot is then the only evidence you have of what happened.